A size of exactly 10000 sends the Python code below to `read_file_summary`, while 9999 sends it to `read_full_file`, because the test is `file_info["size"] < 10000`. The size comes from a prior call to `get_file_info`. The Claude API runs such code under programmatic tool calling, where Claude's code invokes a developer's tools using `code_execution_20260120` or later. Picking a tool from an earlier result is called conditional tool selection.

```python
file_info = json.loads(await get_file_info({"path": path}))
if file_info["size"] < 10000:
    content = await read_full_file({"path": path})
else:
    content = await read_file_summary({"path": path})
```